**Quick pre-check list for Zoom Video SDK on Unity?**

Use `RUNBOOK.md`. The `zoom-video-sdk-unity` skill, which belongs to the partner-built Zoom plugin for Claude in the anthropics/knowledge-work-plugins repository, links to that file under its Operations heading and describes it as a "5-minute preflight and debugging checklist." By that description it serves two purposes: checking things before you run a Unity integration of the Zoom Video SDK, and debugging one. The runbook is separate from the skill's numbered "Start Here" reading list, whose final item is a different file, `troubleshooting/common-issues.md`.